Twice this month, Tomás asked Claude Code to fix a failing test and then had to check by hand that the agent had changed the code and left the test alone. His colleague on the database side keeps a similar manual watch on migration files. Both had assumed that approval gates were only for releases.

In Claude Code, an approval gate is a hook: a script that runs before Claude acts and can allow, ask, or block. A release gate is the clearest example, but hooks are not specific to deployment, because they run wherever Claude acts. During testing, a hook can stop the agent from editing test files while it works on a fix task. During the build, a hook can block edits to migrations and infrastructure when there is no change ticket.